Losing the cached system prompt and conversation without having edited either can be traced to request settings on the Claude API. If cached tool definitions still match, check whether the request moved from standard speed to fast or back, since that invalidates those two levels. Check as well whether searching the web was turned on or off, a change that alters the system prompt. In prompt caching terms, these are the speed setting (`speed: "fast"`) and the web search toggle.